**`server.mjs` and its `listen` callback**

`server.mjs` is the single JavaScript file that holds the whole server in Anthropic's quickstart "Build your first MCP server for Claude". Its Express app listens on `127.0.0.1` at the port in the `PORT` environment variable, or 3000 when that is unset, and prints `http://localhost:3000/mcp` on the default port once it is up. Express 5 passes a taken port to the callback as `err` and does not throw, so the callback prints the reason and exits.

```js
const PORT = Number(process.env.PORT ?? 3000);
app.listen(PORT, '127.0.0.1', (err) => {
  if (err) { console.error(`failed to listen on ${PORT}: ${err.message}`); process.exit(1); }
  console.log(`quickstart-server listening on http://localhost:${PORT}/mcp`);
});
```